Choosing which model Claude uses in a Claude Tag Slack channel can be done in two ways: by a model's identifier or by the name of a model line. The choice is limited to what the organization is entitled to for Claude Tag. The Anthropic Terraform provider takes either form in the string `model`, under `settings` on the `anthropic_beta_claude_tag_slack_channel` resource, where a null value removes the stored choice.